An operations engineer at a travel agency keeps a hand-made spreadsheet sorting Claude's tools by who operates them. He wants his approval service to log that distinction automatically.

Inference hooks, offered only to Claude Enterprise organizations, supply it. Anthropic sends his AI security server a tool call frame listing Claude's tool calls and waits for allow or deny. Each `tool_use` block carries `tool_info.type`:

| Value | Who runs or provides the tool |
| --- | --- |
| `"platform"` | The Claude API runs it while serving the request. |
| `"application"` | Anthropic runs it as part of the application that made the request. |
| `"third_party"` | It is on a server Anthropic knows of, such as a connector or an MCP server. |
| `"client"` | Any other tool, usually run by the application calling Claude. |

A booking connector labeled `"third_party"` hasn't necessarily been vetted by Anthropic, so he shouldn't treat that label as approval. New values might also appear.